The Harness Loop plugin by Thinh Le ships five role agents, and each one owns a single stage of the plugin's process for AI coding agents. The `designer` owns stage 1, the `architect` owns stage 2, the `builder` owns stage 3, the `reviewer` owns stage 4 and the `verifier` owns stage 5. No two of these roles share a stage.